**Declaring that a vault credential is OAuth (Managed Agents, Ruby)**

A vault in Claude Managed Agents (beta) keeps credentials for MCP servers, and a credential's `auth` hash states what kind it is. For an OAuth access token, such as one for Slack's MCP server at `"https://mcp.slack.com/mcp"`, the kind is written as `type: "mcp_oauth"`. Ruby code adding the credential through `client.beta.vaults.credentials.create` puts that pair in `auth`, beside `mcp_server_url` and `access_token`. Code that later rotates the tokens through `client.beta.vaults.credentials.update` repeats the same `type: "mcp_oauth"` pair next to the new `access_token`.